**My settings page in Claude Design needs error and loading versions. Do I have to duplicate the artboard and edit everything by hand?**

No. Claude Design, which builds clickable prototypes from a conversation with Claude, handles a larger change like this when you ask for it in the conversation. A new state or another alternative layout are typical cases. A prompt could read:

"Show how this page handles the empty state, the error state and a loading state. Put each on its own artboard next to the current one."

An artboard is the area of the canvas that holds one screen, so the states end up side by side. Hand edits and comments are also available: you can retype text or drag an element yourself, or leave a comment on one element with Send to Claude checked.